Upgrading a C# service from Claude Sonnet 4.6 to a Sonnet 5+ model breaks any request that still fixes the thinking tokens. What was merely deprecated on Sonnet 4.6 and Opus 4.6 is removed on Sonnet 5+, Opus 4.7+ and Fable / Mythos 5/5.1/5.2, where the Claude API responds with a 400. The code to search for is `new ThinkingConfigEnabled { BudgetTokens = N }`. For all the models named, the Anthropic C# SDK's substitute is adaptive thinking, configured with `ThinkingConfigAdaptive`.